A report generator might pause four times before Claude finishes, and each continuation is another billed request. To keep that turn within a chosen amount, the developer picks a ceiling, keeps a running total of `usage` across the turn's requests, and sends no further resuming request after the ceiling is reached. An application that lets the SDK resume automatically sets the SDK's limit on resuming requests instead. These are the two ways to bound a turn under Resumable Messages, which is in beta.